The report-builder skill in Anthropic's Small Business plugin turns a one-off report into a recurring one by saving its definition. Claude appends the report's spec to `reference/saved_reports.md`, along with the date it was created and the cadence. The skill folder is read-only in most installed runtimes, so that write can fail. When it does, Claude writes the definition to `report-definitions.md` in the owner's working directory and says where it went. The skill regards a definition that silently failed to save as the same bug as never saving it.